**Server-to-server OAuth, including Salesforce, in Claude Tag**

Some services authenticate with server-to-server OAuth, and Claude Tag supports two credential types for them when an admin sets up a custom connector, meaning a credential of Claude's own for a service with an API. An admin connecting Salesforce so that Claude can answer account questions in Slack picks **OAuth 2.0 client credentials**, because that is what Salesforce uses. The other server-to-server choice in the same picker is **OAuth 2.0 JWT bearer**.